A ski resort's marketing app has Claude write seasonal email copy in bulk, and a monthly script collects the output. The developer set the script's deadline by counting from the moment the job finished, and this month there was nothing to fetch.

For the Message Batches API, results stay available for 29 days after the batch is created. The timestamp that counts is `created_at`. The `ended_at` value, which marks the end of processing, plays no part. A batch that spends many hours processing has already used up those hours of its window by the time it finishes.

Once the 29 days are over, the results can no longer be downloaded. Results also follow Anthropic's data retention policy. The developer changes the script to compute its deadline from `created_at` and to save the copy to the resort's own storage soon after processing ends.